Wen, a backend developer, added texted sign-in codes to her Claude account through the website. The next morning she signs in to the Claude Console with Google and is surprised to meet a screen asking for a code there as well.

This is how two-step verification by text message is meant to behave. Once it is on, every sign-in with email, Google, or Apple asks for a code, and that covers Claude Desktop, Claude Mobile, and the Claude Console too. Wen signs in as usual, enters the six-digit code from her phone on the "Confirm it's you" screen, and clicks "Continue."

One exception exists: a person who signs in through their organization's single sign-on (SSO) is not asked for a texted code.